The grow-pipeline skill in Anthropic's small-business plugin delivers its pipeline package in whatever form the owner has stored. Claude checks the `Output preference` in the `## Business context` block, following a rule from the shared style guide `../../shared/artifact-style.md`, and never defaults to a markdown file. If the preference is "best for skill", the skill picks the visual artifact, an HTML page, because the output is a list the owner works from rather than prose.